No errors show in the logs of a video-game patch tracker, yet its "where it says so" links are mostly empty. The app sends patch notes to `claude-opus-5-6` with citations enabled on the document, under a system prompt reading "Return only a JSON object, no other text."

That instruction is the thing to remove. With the citations feature of the Claude API, prompts that demand only JSON should be avoided, whether they appear as user prompts or system prompts. The API accepts such a request and it succeeds, but the response might contain few or no citations. Adding structured outputs is no fix, because `output_config.format` together with citations returns a 400 error. Instead, ask for one line per field in the form "field: value" with a citation on each line, then assemble the JSON object in application code.